One tool can let a Claude API agent perform nearly any action, yet tell the developer's harness (the code that processes Claude's tool calls) very little about what is happening. Every action arrives as an opaque command string, shaped identically no matter what it does. This combination of wide reach and uniform, opaque input describes the bash tool.